**How recent is Claude Sonnet 5.6's knowledge?**

*It came out in December 2026, so I assumed it knows about things up to launch day. I also see two different "cutoffs" listed and don't get the distinction.*

Launch day is later than the cutoff. Claude Sonnet 5.6 was released on December 21, 2026, but its cutoffs fall in October 2026.

Two values are published for the model, a reliable knowledge cutoff and a training data cutoff. For Claude Sonnet 5.6 they are the same: both are October 2026. The reliable knowledge cutoff is the date through which a model's knowledge is most extensive and reliable. Events from November or December 2026 fall after both cutoffs, even though they came before the model's release or close to it.